The cases used to iterate on a Claude API application and the cases held out to test it have to come from one population. Sorting by how each case scored at baseline breaks that requirement, so baseline score is ruled out as a basis for assignment. If an eval will be hillclimbed (improved against round by round) with a split, let chance assign the cases. The method is a random train/test split stratified by `tags[0]`, each case's first tag.